Marcus values a company by discounting its future cash flows and arrives at a figure far from what his team expected. The arithmetic shows no errors, so he suspects the method.

For a DCF (discounted cash flow) model, the audit-xls skill lists five specific bugs to look for. The skill ships in the earnings-reviewer plugin of Anthropic's anthropics/financial-services repository, and it checks these bugs at model scope, after identifying the model type.

The discount rate may be applied to the wrong period, a question of mid-year vs end-of-year timing. Terminal value, the value beyond the forecast years, may not be discounted back. WACC (weighted average cost of capital) may use book values instead of market values. Free cash flow may include interest expense when it should be unlevered. The tax shield may be double-counted. Marcus gets these checks by asking for the whole workbook to be audited.